**Workspace attachment of a Claude Tag Bundle**

A Claude Tag Bundle attached to a Slack workspace can be used in the workspace itself and in every channel in that workspace. A workspace is one of two kinds of destination that the Attach Bundle endpoint accepts in the Claude platform's beta organization API, the other being a Slack channel. The workspace must be set up before the Bundle is attached to it.